A marketing coordinator is already logged in to a dozen work tools in his everyday browser. He dreads retyping every password so that Claude Cowork can use those sites.

The built-in browser in Claude Cowork, part of the Claude Desktop app, can bring those logins over. The first time it opens, it shows the option "Stay signed in to your sites by importing cookies from your browser." Clicking the "Import cookies" button imports saved logins in one step. Import works site by site, so he picks which logins come along. Banking, email and single sign-on sites stay unchecked by default.

Import works from Chrome, Edge and Firefox on macOS and from Firefox on Windows and Linux (beta), but not from Safari. Sites signed in to inside the built-in browser stay available to Claude in future Cowork sessions on that computer.